**Design note: cost levers for Claude Opus 5.6 agents on the Claude API**

Our team runs two agents on Claude Opus 5.6, one for document research and one for coding. This note records the choices that affect what each spends.

**Effort.** Both agents start at `medium`, the default for `output_config.effort` and the main control over how much Claude Opus 5.6 thinks. Our Go service sets it as `OutputConfig.Effort`, the same spelling C# uses, while a Java or PHP client would write `outputConfig.effort`.

**Research agent.** Claude Opus 5.6 can read more than necessary when it has search or document tools, and we saw that here. We placed this text at the start of the system prompt:

```text
Keep each tool output small. Use narrow search terms and print only the few lines or the one section you need. Widen only if the first look misses. The reader sees only your final answer, not your research, so anything you found and left out is lost to them.
```

Anthropic measured a 10–33 percent cost reduction on document and research tasks from this text, along with slightly lower scores on web research and workflow evaluations. We therefore check quality on our own tasks. The coding agent doesn't get the text, as it isn't recommended for coding.

**Coding agent.** Its system prompt asks the model to state a plan before starting and give short updates as it works. Anthropic's testing put the cost of such a request at about 10 percent more output tokens, in exchange for Claude Opus 5.6 reliably sharing its plan first. We accept that increase.